`WithTracerProvider`, found in the `option` package of the Anthropic Go SDK, takes an OpenTelemetry tracer provider (the object that creates spans) and gives it to the client being constructed. It goes in the argument list of `anthropic.NewClient`, where it can sit next to other OpenTelemetry options such as the content mode:

```go
client := anthropic.NewClient(
    option.WithTracerProvider(provider),
    option.WithOpenTelemetryTracesContentMode(option.OpenTelemetryContentModeContent),
)
```